**Preserved-thinking safety fixes do not wait for an eval**

A preserved-thinking safety fix never waits for an eval. On models such as Claude Fable 5.1, editing earlier conversation content invalidates later `thinking` blocks, and every fix that removes such an edit is safe to propose. A project without an eval still has a measurement available: the drop count, meaning how many thinking blocks the Claude API drops for no longer matching their conversation. State prominently that no eval exists and continue the migration.